"Will it cope with a repository as big as ours?" asks an engineering manager whose team looks after a Python codebase that has grown for years. He is deciding whether to recommend a type-checking plugin to the developers who use Claude Code.

The plugin under consideration is Pyright LSP, which integrates Microsoft's Pyright static type checker into Claude Code. Its Claude marketplace listing addresses his question directly: it says that Pyright is designed for performance and can efficiently analyze large Python codebases. The listing also calls the checker high-performance and says the plugin serves Python projects of any size. These are the listing's own claims about Pyright, and he can report them to his team as such when he proposes installing the plugin.